**Q: My understanding is that Binder Gauntlet's Kubernetes jobs shouldn't fetch model weights at run time, and that everything goes into the image. Correct?**

Correct. For Route B of Anthropic's Binder Gauntlet plugin, where GPU steps run as cluster batch jobs, the weights go into the container image at build time so that no job downloads anything. The image must be pullable from the run's namespace and contain the design tools from section 4 of the Binder Gauntlet guide, their weights, `bash` and `tar`. Building it falls to whoever administers your compute, with each tool's own repository serving as its install guide. `TOOLS.md`, the file that tells Claude how to call the tools, records what went into the image and how each tool is called inside it.